**Does every single install have to pass a test before we drop a CA from our MCP tunnel? One of ours handles no traffic.**

That one is exempt from the test. Revoking a certificate authority (CA) on a Claude Enterprise MCP tunnel has two preconditions: no CA replacement is under way, and each install passes a tool call test on the CA that stays. An install needs no test if it serves no requests, or if its CA is revoked or expired.

The exemption covers the test alone. Your idle install's CA remains on the list of CAs in use, and an Owner revokes only CAs missing from that list. These rules apply to research preview tunnels from release 3.0.0 on.